Artifacts are created on four Claude surfaces: chat, Claude Code, Cowork, and Chat and Cowork unified (Cowork's features inside claude.ai chat). That limits what the organization analytics `/artifacts` endpoint reports as `product` to `chat`, `claude_code`, `cowork` and `chat_cowork_unified`. A report built on this endpoint will not see `office_agent`, although that value can appear in Get Connector Usage rows from `GET /v1/organizations/analytics/connectors`.